**Annotated record: what an internal registry says about one Agent Skill**

An organization that runs many Agent Skills with Claude should maintain its own registry, a catalog with an entry for each Skill. The sample below uses YAML for readability. The file layout and the values are the organization's own choices and are not a Skills API format.

```yaml
name: formatting-sales-reports
purpose: Formats the weekly sales report
owner: Sales operations team
version: <version currently deployed>
dependencies:
  - <required MCP server, package or external service>
evaluation_status:
  last_evaluated: <date>
  results: <summary of results>
bundle: sales
```

Five fields make up the recommended content of an entry:

- `purpose` states the workflow that the Skill supports.
- `owner` identifies who is responsible for maintenance, either a team or an individual.
- `version` holds the version that is deployed at present.
- `dependencies` lists whatever the Skill requires from outside its own folder: MCP servers, packages or external services.
- `evaluation_status` gives the date of the most recent evaluation along with its results.

The `name` line follows the naming convention that the whole organization shares. Skill names should be consistent across teams, so `formatting-sales-reports` sits comfortably beside `querying-pipeline-data` and `updating-crm-records`.

The `bundle` line is an optional addition in this sample that records a role-based bundle, a group of Skills assembled for one organizational role to keep each user's active Skill set focused. A bundle should contain only Skills relevant to that role's daily workflows. The sales bundle covers CRM operations, pipeline reporting and proposal generation. Engineering would receive code review, deployment workflows and incident response, while finance would receive report generation, data validation and audit preparation.